**Q: I figured the shopping agent in Anthropic's commerce blueprint only helps people buy, and sends them off to a help page for things like returns. True?**

A: No. The shopping agent in Anthropic's blueprint for commerce agents on Claude answers customer service questions in the same conversation, instead of sending the customer to a support page. Anthropic's examples include where an order is, how to return or exchange an item, and what the refund policy says. A customer who has been searching for products or building a cart with the agent can ask these questions without leaving the conversation.